Members of a climbing gym can ask a chat assistant to freeze their membership. One member did, saw a reply containing what looked like a function call, and was billed the next month as usual. The assistant uses Claude Opus 5 with thinking off.

With thinking off, Claude Opus 5 can write a tool call into its text output. A call written there never runs, so the gym's freeze tool was never invoked. The stray call also stays in the conversation history, where it is present for later turns.

The recommended fix on the Claude API is adaptive thinking at a lower effort level:

```json
{
  "model": "claude-opus-5",
  "thinking": {"type": "adaptive"},
  "output_config": {"effort": "low"}
}
```

If thinking has to remain off, the developer should remove any instruction that tells the model not to think.